**`CLAUDE_CODE_USE_BEDROCK` and `CLAUDE_CODE_USE_VERTEX` on a runner**

`CLAUDE_CODE_USE_BEDROCK=1` sends a Claude Code self-hosted runner's model requests to Amazon Bedrock, and `CLAUDE_CODE_USE_VERTEX=1` sends them to Google Cloud's Agent Platform. Set exactly one provider's variables where the runner's other variables live, such as the container spec or service unit, then restart the runner. With on-demand runners, set them on the workload the `spawn-runner` hook starts. Replace the region and project ID with your own. Self-hosted environments are in public beta on Team and Enterprise plans.

```bash
# Amazon Bedrock
export CLAUDE_CODE_USE_BEDROCK=1
export AWS_REGION=us-east-1
```

```bash
# Agent Platform
export CLAUDE_CODE_USE_VERTEX=1
export CLOUD_ML_REGION=global
export ANTHROPIC_VERTEX_PROJECT_ID=YOUR-PROJECT-ID
```